Sofia, an open-source maintainer, pressed `←` to move her Claude Code session to the background and then hit `Up` to pull back a message she had queued. The screen changed and her text was gone.

Timing decides the result. If queued text is taken back while `←` is still waiting to background the session, the text stays in the input box and Claude Code cancels the switch. If it is taken back at the moment the session moves, the text disappears with the foreground screen and was not sent.

Sofia can recover it. Claude Code saves each taken-back message as its own entry in command history. She reopens the session, makes sure the prompt is empty and nothing is queued, and presses `Up`.